"The configuration isn't in here," Kofi told his teammate. He was building an internal dashboard for their Claude Enterprise organization and had expected one call to return the full Claude Code configuration of every team group. He had called `GET /v1/organizations/claude_code/managed_settings/rbac_groups`, part of the beta Claude Code Managed Settings API, which only Claude Enterprise organizations can use.

The response was correct. That endpoint returns one summary per RBAC (role-based access control) Group, holding the group's ID, its status and two timestamps. The group's managed settings themselves are not part of the entry:

```json
{
  "created_at": "2019-12-27T18:11:19.117Z",
  "rbac_group_id": "rbac_group_012rppKaSVsmTo6NqRDXQXNF",
  "rbac_group_status": {
    "type": "active"
  },
  "type": "claude_code_rbac_group_managed_settings_summary",
  "updated_at": "2019-12-27T18:11:19.117Z"
}
```

Kofi can use this list to show which groups have settings, their precedence order, whether each still exists and when it last changed. It cannot fill a panel that displays the settings' contents.